DIR/judge/screen_r{r}.md is the screening file for round r in a `/math-proof:siege` run, the multi-agent skill of Claude Code's math-proof plugin, where DIR is the run directory. No dedicated sub-agent is launched to produce it. The judge that plans the next round screens the answers from round r's wave of workers and writes the file itself. During the next round's check step, each verdict, " | OK" or " | DEGENERATE: …", is appended to that query's line in DIR/index.md. A DEGENERATE verdict causes nothing to be re-run.